**Timeline: the dates that decide an Acme Insurance desk settlement**

Several rules in Section 9 of the fictional Acme Insurance manual, used by the desk_agent eval in Anthropic's claude-cookbooks repository, turn on when events happened relative to the date of loss or the repair.

**Before the loss: first in-service date or last replacement.** A wear item's age runs in whole years from its last replacement in the service history to the date of loss. For a part never replaced, the count starts at the vehicle's first in-service date. With illustrative figures of 10% a year "after year" 2, a four-year-old part is depreciated 10% times (4 − 2), or 20%. The percentage stays between 0% and the stated maximum and reduces the payable part price, never the labor.

**Policy inception.** The date of loss must be on or after it, or coverage is not in force and the verdict is DENY.

**Endorsement effective date.** An endorsement counts only if this date is on or before the date of loss.

**Lapse date.** A loss on this date, or later but before reinstatement, is excluded under EXCL-07.

**Reinstatement date.** A loss on or after it is covered.

**Before the repair work.** A supplement requested at this point and approved is treated as an ordinary estimate line.

**After the work is finished.** Supplement lines sent now, with no supervisor approval on file, are re-priced and then paid up to $500 in total.

Paperwork in the file settles two other line types. Sublet lines with an invoice on file are paid as billed. Aftermarket equipment lines are limited to $1,000 in total under EXCL-10, unless a custom equipment schedule is in effect, in which case they are paid in full.